Async tools, Anthropic's feature for letting Claude continue working while a tool result is pending, suit certain kinds of work. Anthropic names three good uses: running tests, analyzing large datasets, and searching across many documents. It attaches a condition to that advice, which is that Claude must have other work to do while the tool calls run.